Before wiring Claude Sonnet 5.6 into a brewery's label-copy tool, a contractor wants the smallest Python request that passes and prints readable text. He isn't sure whether he must configure reasoning first.

He doesn't. A Messages API call that meets Claude Sonnet 5.6's request requirements can omit `thinking` entirely:

```python
import anthropic

response = anthropic.Anthropic().messages.create(
    model="claude-sonnet-5-6",
    max_tokens=4096,
    messages=[{"role": "user", "content": "Write label copy for a smoked porter"}],
    output_config={"effort": "medium"},
)

print(f"Stop reason: {response.stop_reason}")
for block in response.content:
    if block.type == "text":
        print(block.text)
```

Claude Sonnet 5.6 still runs with thinking here, and `effort` is the only request parameter that controls how much. The loop picks text blocks by `type` because a response can start with `thinking` blocks. Printing `response.stop_reason` shows why the response ended, which matters since thinking counts toward `max_tokens`. The call also leaves out sampling parameters, forced tool use and a prefilled assistant turn.